Timing runs look promising for a garden-design chat tool. Its conversations carry many photos of a yard, and the engineer has found that sending only the newest messages on each call makes replies begin sooner. She is ready to merge.

The change uses a Claude API message thread, set with the `thread` request field, which lets each call after a conversation's first carry just its new messages. One question remains that the timings cannot answer. Message threads come with data retention terms, and accepting them is a decision for whoever owns the application, made before the thread is adopted to cut latency.

So her proposal links the retention terms next to the measured seconds. The product owner reads both and chooses whether the thread ships. A faster first token does not settle the retention question.